A logistics engineer has an idea for a tutorial notebook built around a problem from his warehouse job, and he wants to know whether the maintainers would be interested before he writes it. Claude Cookbooks, the anthropics/claude-cookbooks repository on GitHub, welcomes proposals for new cookbooks that demonstrate Claude's capabilities.

Its Issue & Contribution Guidelines list four qualities the maintainers look for. A notebook should showcase Claude API/SDK capabilities directly. It should address a practical, real-world use case. It should have clear educational value, with problem-focused learning. And it should be a self-contained example that users can run immediately. His warehouse problem fits the real-world criterion; he would still need to check that the notebook uses the Claude API or SDK directly and runs on its own.